**Why can't Claude Tag join our team's channel?**

Check first whether Claude Tag is installed in your team's workspace. Installation in the workspace is what allows Claude Tag to join channels there, so it has to happen before anyone can work with Claude in those channels. If you are the person responsible for setting Claude Tag up for others in your organization, the admin setup guide is the place to start.

Your personal access is a separate matter from installation. Some organizations limit Claude Tag to certain roles, and if you tag it and receive an access message in return, your admin is the person to ask.